**No `purview_sensitivity_labels` field: can I mark the file unlabeled?**

*For files where Claude's Compliance API omits the Purview field or sends `null`, my report prints "no label". Seems reasonable?*

That conclusion goes further than the data does. A missing or `null` `purview_sensitivity_labels` only means Anthropic has no answer on record about the file's Microsoft Purview sensitivity labels. The file itself may still carry a label.

Several situations lead to this result. Your organization may be one that doesn't get labels, the file may have been uploaded before labels were on, or it may have been added in a way that records no answer. Those are some of the causes, not all of them. "Unknown" is a more accurate entry for your report. Label reporting is in beta for Claude Enterprise organizations.